`client.beta.organization.claude_tag.bundles.plugins` is where the Anthropic Python SDK places plugin operations for a Claude Tag Bundle, which loads plugins into Claude's Slack sessions (beta, Claude Enterprise only). Its `retrieve` method takes a Bundle ID. Its `update` method takes the Bundle ID plus a complete `plugin_ids` list, and that list replaces the old one. This prints a Bundle's plugins:

```python
client = anthropic.Anthropic()

result = client.beta.organization.claude_tag.bundles.plugins.retrieve(
    "capp_011CZkZjLP1cWxj5EtMmdgbq"
)

for plugin_id in result.plugin_ids:
    print(plugin_id)
```